**Feeding a pivot table with fine-grained daily cost**

A spreadsheet that slices each day's cost by workspace, model, service tier, context window, inference geo, cost type and token type needs no separate query per dimension. All seven fit in one request, with the day in `row.starting_at`, each dimension under `row.group` and the figure in `row.cost.amount`. The Python SDK method is `cost.list` in the Usage and Cost Analytics API (beta):

```python
client = anthropic.Anthropic()

rows = client.beta.organization.analytics.cost.list(
    starting_at="2026-09-01T00:00:00Z",
    ending_at="2026-10-01T00:00:00Z",
    time_bucket_width="1d",
    group_by=["workspace_id", "model", "service_tier", "context_window",
              "inference_geo", "cost_type", "token_type"],
    limit=1000,
)

table = []
for row in rows:
    g = row.group
    table.append((row.starting_at, g.workspace_id, g.model, g.service_tier,
                  g.context_window, g.inference_geo, g.cost_type,
                  g.token_type, row.cost.amount))
```